Twelve managed settings lost their beta label in Claude Desktop v19.28495.1, released 2026-12-15 and also covering 19.28495.0, and none of their defaults changed. Five of them concern artifacts: `artifactsEnabled`, `artifactsSlidesEnabled`, `artifactsDesignEnabled`, `artifactsDesignSystemsEnabled`, and `artifactsDesignSystemPlugins`. The other seven are `remoteFileDownloads` and six SSH settings, namely `sshConfigs`, `sshClientPath`, `sshTransport`, `sshHostAllowlist`, `sshHostProgramsPreinstalled`, and `sshHostSandboxUnavailable`.